**The Transports and Security charters in MCP**

The Transports charter and the Security charter are filled-in examples of the group charter template of the Model Context Protocol (MCP). Transports is the example for a working group, and Security is the example for an interest group. Both show a completed version of the template, `.github/CHARTER_TEMPLATE.mdx`, which every MCP working group and interest group must follow when recording its mission, scope, leadership, membership and operations.